Before retiring an old CRM integration, a sales-operations developer wants to know whether anyone's Claude sessions still call it. His first plan is a keyword search across message text, which also matches people merely mentioning the CRM.

The Compliance API's local session transcripts (Claude Enterprise, sessions on users' machines) offer an exact signal. Cowork and Claude Code call each connector tool, meaning a tool from an MCP server, under its own `mcp__<server>__<tool>` name, and that is the `name` of the `tool_use` block. In Python, for a server named `crm`:

```python
calls = [
    b for m in page["data"] for b in m["content"]
    if b["type"] == "tool_use" and b["name"].startswith("mcp__crm__")
]
```

This match does not work for Claude Science sessions. Claude Science calls connectors from code run through its `repl` tool, so those calls appear inside that block's `input` and need matching on the code.